**Decision guide: which control fits a plugin policy in Claude Team or Enterprise**

Plugin governance in a Claude organization uses several separate controls. Start from the goal.

**Every member must have the plugin and keep it on.** Set its installation preference to "Required." It lands in each member's list unprompted with the notice "This plugin is required by your organization." Members have no way to disable or remove it, and it stays on in Claude Code sessions that sync their account plugins, so review its hooks beforehand.

**Only certain teams may have the plugin (Enterprise).** Make the org-wide preference "Not available" and grant access just to those groups. Avoid relying on a "Not available" override for one group, because group access is built to enable tools for teams and is no security boundary: the most permissive setting applies to someone in several groups. Don't reason from group spend limits either. Those take the highest or lowest value, depending on "When members have more than one limit" (formerly "Member limit from groups").

**People may add only approved marketplaces.** An Owner or Primary Owner adds `strictKnownMarketplaces`, an allow list, to the Claude Code managed settings JSON in Organization settings. Type the GitHub organization name with GitHub's exact capitalization, as matching is case-sensitive.

**Specific marketplaces must be kept out.** Use `blockedMarketplaces`, the block list. It can sit beside the allow list, and it wins when a source is on both. Both lists reach Claude and Claude Cowork as well as Claude Code.

**An unwanted marketplace was added before the lists existed.** Remove it, since the lists don't re-check existing marketplaces.

**Users shouldn't upload plugin files.** The lists ignore uploads. Turn off User-created skills on the "Policy" tab of Organization settings > Plugins & skills.